**Q: How is testing organised in anthropic-sdk-rust? I want to verify what my helper actually sends over HTTP, and I'm unsure what tools exist.**

A: The repository's CLAUDE.md splits tests by who wrote the code. Generated code is tested by generated tests, so a test of it is added in the generator. Hand-written tests are for hand-written code, such as your helper.

To test what goes on the wire, start a scripted server from `tests/support` and assert on the request it got. When a test must also run without reqwest, the HTTP client crate that the SDK can be built without, use `transport::mock`. In that module, `MockHttpClient` supplies the answers and `InstantSleep` handles the waits.